**GCP user here. What goes in `provider_config` when I add our Cloud KMS key to Claude Platform?**

Two entries go in: `type` with the value `"gcp"`, and `key_name` with the full key resource name, the path that begins with `projects/`. Here is the Python SDK call that registers a Google Cloud KMS key as a customer-managed encryption key (CMEK) external key through the Admin API:

```python
client = anthropic.Anthropic()

external_key = client.organization.external_keys.create(
    display_name="<friendly-name>",
    geo="us",
    provider_config={
        "type": "gcp",
        "key_name": "projects/<your-project-id>/locations/<region>/keyRings/<your-keyring-name>/cryptoKeys/<your-key-name>",
    },
)
```

The call needs an access token with the `org:admin` scope. It applies to Claude Platform; Claude Models on Google Cloud (Anthropic managed) follows separate CMEK setup steps.